`/research` is an example Claude Code slash command in the command-development skill of Anthropic's plugin-dev plugin, stored at `.claude/commands/research.md`. It takes a topic as its argument and begins like this:

```markdown
---
description: Research best practices for topic
argument-hint: [topic]
model: sonnet
---

Research best practices for: $ARGUMENTS
```

The rest of the prompt has Claude cover four areas: the current state of the project, industry standards, a comparison of the project's approach with those standards, and recommendations that include concrete action items along with priority and effort estimates. One sample call is `/research API authentication patterns`.